`zoomapps-customlayout-js`, `zoomapps-texteditor-vuejs` and `zoomapps-serverless-vuejs` are official Zoom Apps sample repositories that the zoom-apps-sdk skill in the partner-built Zoom plugin marks as Stale. `zoomapps-customlayout-js` demonstrates the Layers API, was last updated Nov 2023 and uses SDK ^0.16.8. `zoomapps-texteditor-vuejs` demonstrates Collaborate with Vue + Y.js, was last updated Oct 2023 and uses SDK ^0.16.7. `zoomapps-serverless-vuejs` is a serverless sample on Firebase, last updated Aug 2024, using SDK ^0.16.21.